**When is supplying just a CA not enough for an MCP tunnel in Claude Enterprise?**

In two situations you have to supply your own server certificate as well as your own certificate authority (CA).

1. **The CA key must stay out of the deployment.** The "your own CA" option stores the key in the deployment. With your own server certificate, the key stays in your own certificate system.
2. **You deploy with `kubectl apply` or Kustomize.** Either method requires your own server certificate.

One of the two is sufficient. In both, you take over work that the tunnel stack's setup component would otherwise do: you issue the server certificate for the stack's proxy, check it and renew it.